# Decision guide: which GitHub setup does Claude Tag need?

Claude Tag needs GitHub access only when a team will give Claude code work, such as branches, pull requests, review or CI follow-up. The way to connect depends on where the code is hosted.

**The organization is on github.com.** Link it from **Organization settings > Git providers** at `claude.ai/admin-settings/source-control`, which uses Anthropic's Claude GitHub App. The person who completes the link must be an owner of the GitHub organization and an Owner in the Claude organization.

**The organization is on a `*.ghe.com` address.** This is GitHub Enterprise Cloud with Data Residency. Despite the word "Cloud" in its name, Claude Tag has you register it in the same manner as a GitHub Enterprise Server host, so use the Enterprise Server route described next.

**The code is on GitHub Enterprise Server (GHES) with a public address.** Claude Tag supports this case. Anthropic's app isn't the one that gets installed: you build the GitHub App on your own instance. Because Claude Tag and Claude Code share the setup, the instructions for creating and registering the app are in the Claude Code GitHub Enterprise Server guide.

**The code is on GHES inside a private network.** An instance with no public address can't be connected. Claude Tag supports GHES on the condition that the host is reachable from the public internet, so check this before creating an app.

**The code is on GitLab.** GitLab has a separate setup that uses a service-account token rather than an installed app.